During a demo, Diego's inventory agent turned out to have calendar tools that he never configured. They came from MCP servers (external tool providers that use the Model Context Protocol) set up elsewhere on his machine and account. He wants the agent limited to the warehouse server he wrote.

Setting `strictMcpConfig: true` in the TypeScript Agent SDK does this. Claude Code then uses the servers passed in `mcpServers` and ignores four other origins: the project's `.mcp.json`, user settings, plugin-provided MCP servers, and claude.ai connectors. The default is `false`, so the option has to be turned on explicitly.

```typescript
query({
  prompt: "List items below reorder level",
  options: {
    mcpServers: { warehouse: warehouseConfig }, // an McpServerConfig
    strictMcpConfig: true,
  },
});
```